A museum audio-guide backend runs on Claude Opus 4.7 and gives Claude one small function that fetches exhibit details. The developer notices several hundred tokens per request that neither the visitor's question nor the short function definition explains.

They come from the tool use system prompt, which the Claude API adds automatically to any request that uses `tools`. Claude Opus 4.7 has the largest listed count: 675 tokens when `tool_choice` is `auto` or `none`, and 804 tokens when it is `any` or `tool`. The default is `auto`, where Claude decides whether to call a tool, so her unmodified requests carry 675.

She should add that figure to her normal input and output tokens when calculating cost. For comparison, Claude Opus 4.8 uses 290 and 410 tokens for the same settings. All of these counts assume at least one tool.